**Q: Any convention for labeling requests in a Claude batch? I was going to tag them all `"summary"`.**

A shared tag won't do. Every request in a Message Batch needs its own unique `custom_id`, the identifier you set on each request. The Message Batches API doesn't guarantee that results come back in submission order, so `custom_id` is what connects a result to the request that produced it.

Beyond uniqueness, pick values that mean something in your system. For article summaries, labels such as `summary-article-1042` and `summary-article-1043` point straight at the right record, which makes matching easy whatever order the results arrive in.